**Pre-merge checklist for a dynamic-workflows agent**

Use this list on any pull request that gives a Claude Managed Agents (beta) agent dynamic workflows, the feature that lets the agent write a workflow and run many agents on a job with many pieces.

1. **The SDK version is new enough.** In Python, the dynamic workflow types arrive with version 1.13.0. A dependency pinned below that, any 0.x release included, needs an SDK upgrade before the typed code can be written.

2. **Annotations come from the SDK.** Where the code names a type for the `multiagent_20261001` block, it should be `BetaManagedAgentsMultiagent20261001Params`, which is the name in both Python and TypeScript. The same release supplies a type for each `workflow_run.*` event, so event handlers use those and not hand-written copies.

3. **The block is in the right place.** In SDK code it is the `multiagent` argument of the create call:

```python
multiagent={"type": "multiagent_20261001", "workflows": {"type": "enabled"}},
```

If the agent lives in a file applied with `ant apply`, the identical block belongs in that file's YAML frontmatter:

```yaml
multiagent:
  type: multiagent_20261001
  workflows:
    type: enabled
```

`workflows` defaults to enabled on this type, but the setting should be written out.

4. **The `system` prompt says when to start a run.** Reject the change if this line is missing. Enabling `workflows` only makes runs available to the agent, and the prompt has to tell it which tasks call for one. Users can still request a run in a `user.message`, but that does not replace the standing instruction.